# Troubleshooting: my gateway rejects a Claude Tag token as expired, and I can't read it

**Applies to:** gateways that verify the identity token, a JSON Web Token (JWT), that Claude presents through Claude Tag's Federated agent access.

**Symptom: `base64 -d` fails on a captured token.** JWT payloads use base64url encoding, which a plain `base64 -d` often can't handle. Put the token in `TOKEN` and decode its middle segment this way:

```bash
python3 -c 'import base64,json,sys; p=sys.argv[1].split(".")[1]; print(json.dumps(json.loads(base64.urlsafe_b64decode(p + "=" * (-len(p) % 4))), indent=2))' "$TOKEN"
```

The output shows the claims and nothing more. No verification has taken place.

**Symptom: the expiry check fails.** Compare the time claims, which are seconds since the Unix epoch. An example token carries these values:

| Claim | Value | Relation to `iat` |
| :- | :- | :- |
| `iat` | 1756600000 | Time of issue |
| `nbf` | 1756599985 | 15 seconds earlier (current behavior, may change) |
| `exp` | 1756600600 | 600 seconds later |

The expiry check passes when `exp` is still in the future, with an allowance of up to 60 seconds for clock skew. If a fresh token fails, look at your server's clock and at the skew setting in your library. If you are replaying a token that you captured earlier, rejection is correct once its 10 minutes and the skew allowance have passed. With the full allowance, the example token is past its limit after 1756600660.

**What to log while investigating.** Record the token's subject (the `sub` claim, which names the organization and the agent) together with your accept or reject decision. Never write the token itself to a log.